**I picked "Always copy full response" in Claude Code by accident, and now `/copy` never lets me choose a single code block. How do I get the choice back?**

Selecting **Always copy full response** in the `/copy` picker set the global config key `copyFullResponse` to `true`. In `/config` that key goes by a different name, **Skip the /copy picker**, so look for that entry and turn it off. You can also set `copyFullResponse` to `false` by hand in `~/.claude.json`.

Once it is `false` again, `/copy` shows the picker whenever the response contains code blocks or blockquotes, and you choose one block or the full response.